Claude Design can be started from a conversation in two ways. The user asks for a design, for example "Make a one-pager from this proposal," or selects Output > Design in the message box. Claude builds the design beside the conversation, where it is then refined. The Artifacts tab is another entry point: the user picks a Design template there. If the library appears instead, the user opens it and selects "Artifacts" if tabs are shown. When the page shows no templates, clicking "New" in the top right is the next step.